Preparing an account summary, a revenue operations analyst finds two pieces of evidence that conflict. Half a year ago the customer attended an event, and yesterday its logins fell off. He has to decide which one should shape the summary.

The first interpretation principle in the signals guide of the Common Room plugin's account-research skill settles it: "Recency matters most." A signal from yesterday far outweighs one from 6 months ago, and the guide instructs, "Always note timestamps." Here the login frequency drop, which the guide reads as a risk of disengagement or churn needing proactive outreach, carries far more weight than the old event attendance, even though attendance is normally a strong engagement and intent signal. He leads with the drop and writes the date beside each signal.